If a hook exits with a failure code during `claude -p --init` and the run keeps going anyway, or if the `systemMessage`, `continue`, or `hookSpecificOutput.additionalContext` it printed has no effect, Claude Code is behaving as designed. For this lifecycle event, no exit code halts execution, and the hook's JSON output fields are discarded regardless of how it exits. These rules apply to hooks on the `Setup` event, which can't block.